**Access needed for Claude SSO setup**

Single sign-on (SSO) setup for Claude Team plans, Enterprise plans and Claude Console organizations requires access to two systems outside Claude. The first is the DNS settings for the company's email address domain. The second is the company's SSO Identity Provider (IdP), the service used to log in to third-party applications, such as Okta or Google Workspace. Anyone who lacks permission to manage Claude or the company's DNS settings should contact the organization's IT Administrator.